"How SCIM sync works for Enterprise organizations" is a Claude Help Center article that explains SCIM sync, with Enterprise organizations as its stated scope. SCIM is one of the two provisioning options, along with JIT, in the "Identity management (SSO, JIT, SCIM)" collection where the article appears. Configuring SCIM is the subject of another article there, "Set up JIT or SCIM provisioning".